During code review at a travel agency, a new hire points at the line that makes Claude build itinerary decks and asks what its three values mean and which one to change for a different file format.

```python
container={
    "skills": [{"type": "anthropic", "skill_id": "pptx", "version": "latest"}]
}
```

This is an Agent Skills entry in a Claude Messages API request, written in Python. A Skill gives Claude specialized expertise for a task, and each field of the entry has one job:

- `type: "anthropic"` indicates that Anthropic manages the Skill.
- `skill_id` identifies the Skill. Here `"pptx"` is the PowerPoint Skill.
- `version: "latest"` picks the version that was published most recently.

For another format, `skill_id` is the value to edit: the other pre-built identifiers are `xlsx`, `docx` and `pdf`. The request must also enable the code execution tool in `tools`, on a model that supports it.